**`async def` for MCP Python SDK tools**

`async def`, used in place of `def` at the start of a tool's function in the MCP Python SDK, lets the tool send progress updates while the function is still running. Progress updates are short messages on how far along the tool is, and they keep Claude Code from ending a long call. The keyword is one of three changes needed. The tool also needs a `ctx: Context` parameter and calls to `await ctx.report_progress(...)`.

```python
from mcp.server.mcpserver import Context

@mcp.tool()
async def install_on_tablets(version: str, ctx: Context) -> str:
    ...
```